While learning how plugin catalogs work, a student named Aiko copied an example she admired, kept its name, `claude-plugins-official`, and swapped in her own plugins. The check passed, yet registering the catalog on her machine was refused.

In Claude Code, a plugin marketplace is named by the top-level `name` in `.claude-plugin/marketplace.json`. The exact names of Anthropic's official marketplaces, including `claude-plugins-official`, pass `claude plugin validate`. The refusal comes one step later, when the marketplace is added. Claude Code then shows a message that starts `The name '<name>' is reserved for official Anthropic marketplaces`.

Aiko needs to change `name` to one of her own, ideally something other authors are unlikely to pick, validate again, and add the marketplace once more. Her case shows why a marketplace should be added locally before sharing, since validation alone doesn't catch a reserved official name.